**I'm building a small wrapper around the Claude API's federation endpoints and want to know how many methods each resource needs. Do they all support the same operations?**

Two of the three match. Federation issuers and federation rules each have five operations: create, list, get, update and archive. The workspaces attached to a federation rule are different, with three operations: add, list and remove. A wrapper covering all of the Claude API's workload identity federation endpoints therefore needs five methods for issuers, five for rules and three for rule workspaces. All of them share one authentication requirement, an OAuth access token with the `org:admin` scope, and none of them accepts an Admin API key.